**Q: How do I sign in, sign out, and check which org I'm connected to with the Salesforce Development plugin in Claude Code?**

Three slash commands cover it. `/login` authenticates to a new Salesforce org via the browser and can optionally set that org as the project's default target. `/logout` signs out of one org or all of them, and it confirms before the destructive action. These two commands correspond, in that order, to the following Salesforce CLI calls:

```
sf org login web
sf org logout
```

The third command, `/org`, shows just the connected org's details: alias, edition, API version, instance URL and username.